A group in a Claude Enterprise organization identifies its attached roles by ID in `role_ids`, so an audit script may hold a custom role's ID without its name. There is no need to page through the whole role catalog to resolve it. One Admin API request under the `read:members` scope returns that role alone: `GET /v1/organizations/rbac_roles/{rbac_role_id}`. The Python SDK form follows.

```python
client = anthropic.Anthropic()

role = client.beta.organization.rbac_roles.retrieve("rbac_role_01CdEfGhIjKlMnOpQrStUv")
print(f"{role.id}: {role.display_name}")
```